A local historian, Hélène, is pasting long transcripts of village council minutes into Claude. She worries about two things: using up her allowance without realizing it, and pasting more text than Claude can handle. Her workaround has been to count words by hand and log every message in a notebook.

Claude tells users about both situations. It sends a notification when the user has reached their usage limit, which on the free Claude plan is session-based and resets every five hours. Claude also notifies the user if a prompt, the message sent to Claude, exceeds the available context window, the amount of text the model can take in at once. Hélène can rely on those notices to learn when she has hit either boundary. For more on both, the Claude Help Center has the article "How do usage and length limits work?"